The `customer-inquiry-intake` skill of the Claude for Manufacturing plugin outputs several items besides its intake form. Open questions come as plain, sendable email text. The missing register lists what was never stated: the field, why it matters and where it should have come from. The ambiguous register lists what was stated more than once, with every value, its source and why the difference matters. The bid/no-bid recommendation gives reasoning and specific constraint violations, and is marked provisional while questions are open. A staleness notice appears when it applies. A customer term clashing with the plant's standard is flagged, never silently accepted.